**New admin here. If I add someone to Claude Enterprise and haven't given them a group limit or a personal one yet, what limit do they have?**

They get the seat default limit. In Claude Enterprise this number is set under Spending defaults, and it is the spend limit a member has before any group cap or per-member override is set. A group cap is a per-member limit inherited by everyone in a group, and a per-member override is a limit set for one individual. The seat default sits underneath the group caps, so check its value under Spending defaults to see what your new member starts with.